**Q: Short version, please: what do I need so users see all of Claude Opus 5.6's progress updates?**

You need one change to the request and one to the display.

First, send this thinking setting on the Claude API, along with the `thinking-display-updates-2026-08-18` beta:

```text
thinking: {"type": "adaptive", "display": "updates"}
```

Second, show users the `text` blocks plus each `thinking` block that has text in it.

Both steps matter because Claude Opus 5.6 splits its updates across two block types. The plan and most short updates come as `text`. Updates longer than a sentence or two come as progress-update `thinking` blocks, which are empty by default. With the beta setting, each of those blocks holds a summary of its update, and the model's reasoning stays hidden.